The connection works, the records look right, and a production manager is about to leave the conversation. He has not asked what could stop the data from arriving next quarter.

Step 12 of the custom-connector skill in the Claude for Manufacturing plugin tells Claude to raise that subject now, while the customer is still paying attention. The explanation covers token expiry and the renewal path, vendor API changes that arrive without warning, and rate limits. Two items depend on the tier, which is the rung of the skill's access ladder that the connector uses: schema drift at Tier 4, the read-only database view, and task limits at Tier 5, the Zapier bridge.

The skill states its reason as a principle: "A connector that fails silently is worse than no connector." Further detail is kept in `reference/credentials-and-failure-modes.md`, which Claude is told to read.